**Worked example: pricing 1,000 sublease summaries on the Claude API**

A firm holds 1,000 sublease agreements, each 300,000 characters long, and wants Claude to summarize them all. Anthropic's published estimate for this job can be rebuilt in three steps.

*Input size.* When Anthropic ran its example summarization prompt on a sample sublease agreement, the request consumed about 105,000 input tokens on Claude Opus 5.5 and about the same on Claude Haiku 5.5. That works out to roughly one token for every 2.8 characters. Anthropic applies this rate to 300,000 characters and uses 108,000 input tokens per agreement, which makes 108 million for the whole set.

*Output size.* The estimate allows 6,200 output tokens per summary on Claude Opus 5.5 and 3,100 on Claude Haiku 5.5. Both counts include thinking tokens along with the summary text. Across 1,000 summaries, the totals are 6.2 million and 3.1 million.

*Rates.* Claude Opus 5.5 charges $4.00 USD per million input tokens and $20.00 USD per million output tokens. Claude Haiku 5.5 is priced here at its long-prompt rates of $0.50 and $2.50, which apply to prompts over 100,000 tokens.

- Claude Opus 5.5: 108 × $4.00 = $432.00, plus 6.2 × $20.00 = $124.00, for **$556.00 USD**.
- Claude Haiku 5.5: 108 × $0.50 = $54.00, plus 3.1 × $2.50 = $7.75, for **$61.75 USD**.

A team planning to use Claude Opus 5.6 can read the Opus line as a guide. Its prices equal those of Claude Opus 5.5, though its token counts can differ.